# Worked Example: From Bank Feed to Reports with Intuit Accountant Suite

Consider a bookkeeper closing one client's QuickBooks books in Claude through the Intuit Accountant Suite connector, which is built for accounting and bookkeeping firms. The steps below follow the capabilities in the connector's listing. The listing gives tool names without descriptions, so the tools are placed beside each step by name.

**Connect the accounts.** The bookkeeper links the client's bank and card accounts. Tools in this area include `bank_feed_list_connections` and `bank_feed_sync`, along with the two import tools, `bank_feed_transaction_import_start` and `bank_feed_transaction_import_check`.

**Categorize and match.** As transactions arrive, they are categorized and matched. The related names are `bank_feed_list_transactions`, `bank_feed_categorize`, `bank_feed_get_match_candidates` and `bank_feed_review`. Three tools concern bank feed rules: `bank_feed_create_rule`, `bank_feed_list_rules` and `bank_feed_delete_rule`. The bank feed group also contains `bank_feed_check_posting_status`, `bank_feed_run_read` and `bank_feed_delete_excluded`.

**Reconcile and close.** Each account is reconciled to its statement, and the books are then closed. The connector can also keep the client's chart of accounts, products, customers and vendors clean and current.

**Report.** The bookkeeper asks Claude in ordinary language for a trial balance, a profit and loss, and a balance sheet. Cash flow, general ledger, and A/R and A/P (accounts receivable and accounts payable) aging reports can be requested the same way. So can a sales breakdown by customer or product, or a custom report.